**Q: A changed host key in Claude Desktop just means somebody reinstalled the server, right? I usually click past these.**

A reinstall is only one of two explanations. A machine that was rebuilt or reinstalled does present a new SSH host key, the key that identifies it to Claude Desktop. Something that intercepts the connection between you and the machine also presents a new key.

If you've connected to this machine before and nothing changed on it, don't connect. When you do know of a rebuild, still check the key first: compare the new key's fingerprint with the machine's own fingerprint, and trust the key only if the two match.